**Q: Is wrapping `client.messages.parse()` in try/catch enough protection in TypeScript, or can a bad structured output slip past it?**

One case can get past it. When a model later than Claude 5.5 stops with `schema_enforcement_failed`, meaning that the response didn't match your JSON schema, `content` can be empty. If `content` has no `text` block, the Claude SDK's `parsed_output` is `null` in TypeScript and `None` in Python. Code that reads a field from it next has nothing to read.

The catch block is still needed, because `parse()` raises `AnthropicError` (`pydantic.ValidationError` in Python) when the JSON is cut short. Pair it with a check: look at the stop reason before touching `parsed_output`, and use the value only at `end_turn`.